**Q: In Claude Managed Agents I chose `limited` networking and left `allowed_hosts` without any entries, assuming that means "no filter yet." Will the web tools work until I fill it in?**

They will not bring anything back. With `limited` networking, `allowed_hosts` defines the hosts that `web_search` and `web_fetch` can draw from, and a list with no hosts matches nothing. `web_fetch` returns no page and `web_search` returns no search result, even when both tools are enabled in `agent_toolset_20260401`.

Add the hosts the agent needs to the environment's `allowed_hosts` to get content flowing, and remember that each host you add is then open to the sandbox as well. An `allowed_domains` list on the tool does not replace this step: under `limited` networking, the sites belong in `allowed_hosts` too.